An insurance-claims team has pointed its agent server at new storage. The developer's idea for verifying it is to upload a damage photo and see what happens.

A direct check already exists. Each self-hosted Claude Managed Agents server tests its file store, the bucket or directory behind the Files API (in preview), when it starts, and logs the result. On Kubernetes:

```bash
kubectl -n cma-server logs -l anthropic.com/role=server --tail=-1 | grep 'file store'
```

On Docker Compose:

```bash
docker compose logs cma-server | grep 'file store'
```

Three outcomes are possible. The line `the file store works: the server wrote, read and deleted an object` means the store is ready. A line saying `the file store failed its check` carries the cause in its `error` field. If neither line appears, read the logs to check that the server started.